**Where the `sessionStatusLine` key goes**

`sessionStatusLine`, the key that turns on the status line above the message box in Claude Desktop on third-party (3P), belongs in the same configuration source as the organization's other keys. In a macOS profile or the Windows registry, its value is written as a JSON string. When the key comes from a bootstrap server, it applies only after the user approves it in a dialog, unless the device trusts the server's values without prompting.